**A visible signature without certification**

A signature that shows up on a PDF page is not necessarily a certified or cryptographic digital signature. When Claude answers a request such as "Sign this on page 3" by placing a picture of the user's signature at chosen coordinates, the document gains a visual mark only. That limit applies to signing with the PDF Viewer plugin's `view-pdf` skill, found in the anthropics/knowledge-work-plugins repository on GitHub. Someone who needs a certified digital signature will not get one from this skill, because it does image stamping only.